**I run a small sales team and we already keep everything in Salesflare. Am I right that the Claude connector is useful for more than fetching records, like spotting deals we've let slip?**

Yes. Beyond lookups, the Salesflare connector for Claude can be used to summarize relationship history, identify deals that need follow-up and prepare better outreach based on real CRM context. Before writing to a prospect, for example, you could ask Claude to summarize your history with that account and use it as the basis for the message. The connector's listing in the Claude marketplace says it brings CRM context into Claude "so sales teams can work faster while staying grounded in their actual Salesflare data."